# Questions about tools and git in the ci-review skill

**Where is ci-review defined, and what is it for?**
It is a skill of the Claude Security plugin for Claude Code, at `plugins/claude-security/skills/ci-review/SKILL.md` in anthropics/claude-plugins-official, described as "The scan that the plugin's GitHub Action runs." Its frontmatter includes `disable-model-invocation: true`, and its `allowed-tools` list names Read, Glob and Grep.

**May the skill change the repository through git?**
No. It instructs Claude to use git for reading and to write nothing through it.

**How are git commands spelled?**
Plainly, from the repository root. Where another text in the plugin puts variables in front of git or adds `-C`, Claude types the bare form, because the job's environment already supplies git's settings and Claude Code may refuse any other spelling. The two prescribed reads are:

```
git ls-files
git show <rev>:<path>
```

The first lists files and the second reads one file at a revision; `ls-tree` is not used.

**What commit do suggested patches start from?**
The full commit id that the scan stamped, stored as `revision.commit`. The repository root is taken from `git rev-parse --show-toplevel`.

**Does an unclean working tree block patch suggestions?**
It does not. The scan recipe's rule to make no fix offer there is meant for a session with a user.

**Which findings get patches?**
When patches are enabled, the suggest-patches recipe runs only if some finding without `older_than_the_change` survived, and its selection is `all`. The exception is a `change_scan_effort` of `high` in the probe file `.git/claude-security-probe.json`: there `all` takes older flaws too, so Claude lists the ids of findings lacking that marker, as in `F1,F3`.